**Q: Payroll accruals at month-end: what entries does Anthropic's journal-entry-prep skill list?**

The journal-entry-prep skill in Anthropic's Finance & Accounting plugin (GitHub repository anthropics/knowledge-work-plugins) gives four typical entries for accruing compensation and related costs for the period:

| Accrual | Debit | Credit |
|---|---|---|
| Salary | Salary expense (by department) | Accrued payroll |
| Bonus | Bonus expense (by department) | Accrued bonus |
| Benefits | Benefits expense | Accrued benefits |
| Payroll tax | Payroll tax expense | Accrued payroll taxes |

The salary accrual is for pay periods that are not aligned with month-end. Salary and bonus expense are the two debits that the skill marks as booked by department. Qualified financial professionals should review these entries before posting.